**Starting a brand-new project and an older tutorial told me to use Claude Opus 4.8. Should I build on it or pick something else?**

For new work, look at Claude Opus 5.6, which is the current Opus model. Claude Opus 4.8 has become a legacy model, and Claude Opus 5.6 is the suggested place to migrate from it. Legacy does not mean unavailable: requests with the model ID `claude-opus-4-8` still work, so the tutorial's choice of model remains usable. The recommendation for anyone on Claude Opus 4.8 is to consider moving to Claude Opus 5.6. If you do begin with Claude Opus 4.8, there is a migration guide that describes what changes when you move from it to Claude Opus 5.6.